While rebuilding a saved conversation for a newsroom research assistant, Paolo finds blocks recording that Claude searched the web, although his own code never defined or ran such a function. He needs their shape to include them in the next request.

These are `server_tool_use` content blocks in the Claude Messages API, which record calls to server tools. Each has an `id` matching `^srvtoolu_[a-zA-Z0-9_]+$`, an `input` object and a `name`. The `name` is one of seven values:

- `web_search`
- `web_fetch`
- `code_execution`
- `bash_code_execution`
- `text_editor_code_execution`
- `tool_search_tool_regex`
- `tool_search_tool_bm25`

Paolo's history loader can recognize them by `type: "server_tool_use"`, which separates them from `tool_use` blocks, and can validate the `srvtoolu_` prefix and the name against this list. The block also accepts optional `cache_control` and `caller` fields.